`enum` and `const` restrict a value in a Claude structured outputs schema, and the output matches the given values exactly. Both keywords accept only strings, numbers, booleans, or nulls. Placing a complex type within an `enum` returns a 400 error. The limitation is shared by JSON outputs and strict tools (`strict: true`), and some structured outputs rules differ on Claude 5.5 and earlier models.

```json
{ "type": "string", "enum": ["low", "medium", "high"] }
```